The Macaly Cloud listing in the Claude marketplace includes example requests that a user can give Claude. Among them are "Build a website for my business and publish it," "Create a landing page with a signup form that saves leads," "Build a customer portal where clients can sign in," "Create a dashboard to track orders and inventory," and "Add a database to my app so it remembers what users enter."